While tallying flagged messages for her nonprofit's monthly summary, Ingrid finds two labels that don't name any kind of harm. She considers merging them into one row called "cleared" and asks whether they mean the same thing.

They don't. Both are values of `BetaComplianceReviewPolicyCategory`, Anthropic's label for why messages were flagged in the Claude platform's beta Compliance API, and each has its own meaning:

- `benign` means reviewed and found within acceptable use.
- `undetermined` means that the reviewed records do not support a category judgment.

The first states a finding: the use was acceptable. The second says that the records did not support assigning a category, which is not a finding of acceptable use. Ingrid keeps two rows, and only the `benign` row is described as within acceptable use.